**Rules that have to be there from the first message**

Priya maintains a JavaScript monorepo and begins every Claude Code session by pasting the same note: "Use pnpm, not npm. Run tests before committing." When she forgets, she has to correct a command later.

Her note belongs in a CLAUDE.md file, which holds persistent context for Claude Code. At session start, Claude Code loads the content of CLAUDE.md files at three levels: managed, user, and project. That content then stays in every request of the session, so the rules are present on the first message and on the fiftieth.

Priya puts her two sentences in the project's CLAUDE.md and stops pasting. The same behavior has a cost: whatever the file contains takes up context on each request, so it suits "always do X" rules and project conventions.